**Asking for a server URL before connecting**

Some connectors have each person type a server URL in Claude before the connection is made; others present a picker for a region. Either design rules out the beta **Continue with Claude** sign-up, in which new users create an account with the developer's application while adding the connector. The requirement behind this is that no form may appear in Claude ahead of the connector connecting.